Claude Code artifacts, the live and interactive web pages built from a session's full context, can take several forms. Anthropic's June 18, 2026 beta announcement gave four examples: pull request walkthroughs, system explainers, dashboards, and release checklists. It described these as pages that update as the session works. An accompanying image showed the Claude Code terminal publishing a returns dashboard as an artifact with a claude.ai link.